**I've always left notes columns blank unless something odd happened. Is that fine for the options table in a Claude API latency search?**

Not for this table, because Note has assigned content. In a measured latency search, where many changes to a Claude API workload are weighed on an eval, the options table gives each lever (candidate change) a row ending in Note. That cell says which route measured the lever.

It has a second job when the lever is a trade, meaning it gains something at the expense of something else. The Note then says what the trade gives up. The figures themselves sit one column earlier, in Result: the ratio to the same pass's baseline with its interval, then quality and cost per task.